**Q: Engineering and marketing each have their own Claude organization, and we all share one Slack workspace. Can both organizations connect Claude Tag to it?**

Only one can. For Claude Tag, which is Claude working in a team's Slack channels, a Slack workspace pairs with one Claude organization at a time, and the same limit applies to an Enterprise Grid. A company with several Claude organizations should determine which one holds the pairing before connecting. In your case, engineering and marketing need to agree on one. The chosen organization must be on a Team or Enterprise plan, and one of its own Owners or its Primary Owner does the pairing.